**Redirects, agent identity and telemetry destinations in Java**

Four capabilities reached Java users of the Claude API on 2026-10-14. Redirect following became a request option, `followRedirects`. Telemetry destinations and their test endpoint became available through the Admin API. A Managed Agents agent could carry `execution_identity`, and a call that lists spend limits could return the `organization_type_not_supported` error. The release behind all four was Anthropic Java SDK 2.72.0.